`investigation-open`, the skill that opens new internal investigation matters in Anthropic's claude-for-legal `employment-legal` plugin, includes a check against replacing existing work. Investigation matters have a slug, meaning a short identifier. The skill's third instruction to Claude reads: "If a matter with the same slug already exists, warn before overwriting."